**Explainer: what the code execution container means for data in programmatic tool calling**

When Claude uses programmatic tool calling, it writes a script that invokes a developer's tools, and the script runs in a sandbox container. Those are the same containers that the code execution tool uses, because the feature is built on the code execution infrastructure. Its data-handling terms follow from that foundation.

**Retention.** Container data, which includes execution artifacts and outputs, is kept for up to 30 days.

**Zero data retention (ZDR).** The feature's ZDR status is "Not eligible". The reason given is the container design together with the retention period of up to 30 days.

**HIPAA.** The status here is also "Not eligible". A workload that requires HIPAA coverage, like one that requires ZDR, cannot depend on programmatic tool calling, and a developer should not assume that either arrangement extends to it.

**Which requests are covered.** These terms apply to `/v1/messages` when it is used with the `code_execution` tool. That combination is how the feature is reached: programmatic tool calling is offered through the Messages API, on select models, and it requires code execution tool version `code_execution_20260120` or later.

**No second route through Managed Agents.** Programmatic tool calling is not available in Managed Agents, so the feature cannot be reached there in place of the Messages API.

To tell whether an integration falls under these terms, look at two things in its requests: the path (`/v1/messages`) and the presence of the `code_execution` tool.